In the Claude API C# SDK, `Base64ImageSource` is filled in with an object initializer that sets two properties. `Data` receives the image as a base64 string, and `MediaType` names the image format with a value such as `MediaType.ImagePng`. The finished object is assigned to the `Source` of an `ImageBlockParam`.

```csharp
string imageData = Convert.ToBase64String(File.ReadAllBytes("chart.png"));

var image = new ImageBlockParam
{
    Source = new Base64ImageSource { Data = imageData, MediaType = MediaType.ImagePng },
};
```

`Convert` comes from `System` and `File` from `System.IO`.